**What comes back after an IP allowlist is replaced**

After a successful `POST /v1/organizations/ip_allowlist`, the beta Replace IP Allowlist method of the Claude API, the 200 response describes the organization's list. In one example, it carries the ranges in `ip_ranges`, a version string in `ip_ranges_version`, the marker `"type": "ip_allowlist"`, and this `enforcement` value:

```json
"enforcement": {"admin_access": {"type": "any_address"}, "type": "enabled"}
```

The object returned in that response is named `BetaIPAllowlist`.